Style rules for a legal-translation agent at a language agency come from two places: the `system_prompt` option (`systemPrompt` in TypeScript) and several nested `CLAUDE.md` files, as the Claude Agent SDK allows. The developer rewriting it in Ruby for Claude Managed Agents (beta) needs to know what holds all of that guidance.

One field does. Both the system prompt and the `CLAUDE.md` hierarchy map to a single `system` string on the agent, so the developer merges the rules into one text. The field's spelling depends on the SDK language: Ruby uses `system_`, while C# and Go use `System`. A Python version looks like this:

```python
agent = client.beta.agents.create(
    name="translation-agent",
    model="claude-opus-5-6",
    system="Translate formally. Keep defined terms consistent.",
)
```

Later edits to that string produce a new server-side version of the agent.